**Core sample notes: quick summaries and careful ones**

A geology lab has Claude Mythos Preview condense drilling notes. Routine boreholes should get a plain summary, so the script turns reasoning off for them, while unusual ones should get a fixed reasoning allowance. The routine requests fail with a 400 `invalid_request_error`:

```text
"thinking.type.disabled" is not supported for this model. Thinking defaults to adaptive mode when not specified; use "thinking.type.enabled" with "budget_tokens" for extended thinking.
```

Claude Mythos Preview has thinking always on, so the Claude API refuses `thinking: {"type": "disabled"}`. For routine boreholes the script should omit `thinking`, which gives adaptive mode, and lower effort to reduce cost or latency. For unusual boreholes it can use extended thinking, the mode with a token budget, where `N` is the number of tokens:

```text
thinking: {"type": "enabled", "budget_tokens": N}
```

No other always-on model accepts extended thinking, so that branch is specific to Claude Mythos Preview.